"Inverted items as a smoke test" is one of the per-case checks in Claude Platform's eval health checklist. It looks for items in an evaluation suite where a clearly weaker model or prompt variant earns a higher score than a clearly stronger one. A smoke test is a fast way to expose a fault, and these items play that role because the cause is far more often a bug in the case or in the grader (the scoring logic) than a real reversal in ability. The check directs close inspection to exactly those items.